"The path to an AI-native SDLC" (Anthropic, December 17, 2026) describes how to set risk levels as part of Step 1. A senior engineer and the organization's control owner are asked to sort recent changes into three lists, giving their rationale: exploration, routine and critical. Ideally these decisions are driven by a review of industry regulations and the scope of the impact, as well as data on past incidents, issues, reverts and fix-forwards.